Late in the evening, a middle school life science teacher types a hurried message to Claude: "need to teach photosynthesis tomorrow." He never uses the word "plan", and he isn't sure the message will be read as a request for a lesson.

That sentence appears as an example trigger in the description of Anthropic's `k12-lesson-plan-creation` skill. The skill is meant to trigger in two ways. Explicit requests name the product: a lesson plan, mini-lesson, unit plan or daily plan. Implicit teacher intent shows the need without naming it, as in the photosynthesis message or "I'm teaching long division to 5th graders." The description gives one core signal behind both kinds: the teacher needs new instructional content created. The science teacher's message meets that test, so it falls within the skill's triggers.